The prefix check, which verifies that the conversation before a replayed thinking block is unchanged, stays active on Claude Haiku 5.5 when the request sets `thinking: {"type": "disabled"}`. It covers the thinking blocks already in the history. In an observed Claude API request, an edited history sent with thinking disabled and the beta header alone listed `thinking_mismatch_allowed`. Since `drop_block` mode is unavailable with thinking disabled, two remedies remain: keep the history append-only, or strip the thinking blocks from the edited turn onward.